A deployment's `agent` argument has to be repointed in an earlier apply than the one that removes the old agent, if you want the Anthropic Terraform provider to keep the deployment unarchived. The first apply includes:

- a resource block for the new agent
- each deployment's `agent` argument aimed at the new agent, with `version` updated if the argument sets it
- deletion protection turned off on the old agent

Wait for it to succeed. The second apply then removes the old agent's resource block.